Priya, a developer at a logistics firm, has finished wiring her company's shipment records into a set of tools that a language model can call. The tools run without errors, but she cannot tell whether a model could actually use them to answer a hard question from a dispatcher.

The MCP Server Evaluation Guide addresses this problem. It is the file `skills/mcp-builder/reference/evaluation.md` in Anthropic's anthropics/skills GitHub repository, part of the mcp-builder skill. It gives guidance on creating comprehensive evaluations for MCP servers, which provide tools to large language models (LLMs). In the guide's words, evaluations "test whether LLMs can effectively use your MCP server to answer realistic, complex questions using only the tools provided." Priya would therefore write realistic, complex questions about shipments and check whether an LLM can answer them with her server's tools alone.